**Is there a graphical view of a Managed Agents session I can launch from the CLI?**

*I prefer the Console's session viewer to a text UI, but I live in the shell.*

Add `--web` to the `ant` CLI's connect command:

```sh
ant beta:sessions connect sesn_011CZkZAtmR3yMPDzynEDxu7 --web
```

This starts a local server on `127.0.0.1` that serves the Console's session viewer for that session. The command prints the URL and opens your browser to it. If you would rather open the link yourself, pass `--no-browser` to skip the automatic launch. The local server stays up until you press Ctrl+C, so leave the command running while you use the viewer.